# Questions about controlling spend on Claude Fable 5.2

**Can I save tokens by telling the model not to deliberate?**
That usually worked on Claude Fable 5.1, with a line such as "answer directly without deliberating." Anthropic's tests found that Claude Fable 5.2 kept thinking at `medium` effort and above despite the line. At `high` and above, thinking precedes nearly every Claude Fable 5.2 reply. The control to use is effort, the parameter for thinking depth: choose a lower level for easy turns that take too long or cost too much.

**Why is my agentic coding session expensive?**
Look at subagents, the helper agents that a model delegates work to. They can be responsible for a large part of a session's cost. Claude Fable 5.2's tendency to delegate depends on your harness and tasks, and it delegates readily in an agentic coding product whose prompts invite that.

**What do batch processing and fast mode cost?**
Per million tokens, batch processing is $4 USD for input and $20 USD for output. Fast mode is $16 USD for input and $80 USD for output. Claude Mythos 5.2 has the same rates.

**Do I pay when the safety classifiers refuse a request?**
For a refusal that arrives before any output, billing depends on the refusal category. Billed or not, the request uses up rate limit.

**Does retrying a refused request on another model add cache cost?**
Switching models has a prompt-cache cost, and fallback credit refunds it.